`AskUserQuestion` in the Claude Agent SDK carries questions that Claude writes. Claude generates both the question text and the options, and the application's job is to display them and return what the user chose. The tool is not a way for a developer to supply custom wording. Anyone who wants to ask users a question of their own asks it from application logic.